**Q: I took `managed-agents-2026-04-01` for a model ID with a date on the end. Isn't it?**

It is a beta header, not a model name. On the Claude API, a beta header lets a developer use experimental features and new model capabilities before they become part of the standard API. `managed-agents-2026-04-01` is the beta header for Claude Managed Agents.

Web domain restrictions show how it applies. These are the `allowed_domains` and `blocked_domains` lists that limit the hosts that `web_search` and `web_fetch` can reach. In Managed Agents they are in Beta for all models, and the header is required. In the Messages API they are Available, and no beta header is listed for them. Model IDs look different, for example `claude-opus-4-8`.